`idle` with `requires_action` is what a Claude Managed Agents (beta) session shows during a workflow run when two conditions hold together: no thread is working, and a thread is waiting on your client. A workflow run executes an agent-written program whose agents each work in their own session thread. This state doesn't cover every wait, because a run's thread can be waiting on you while the session remains `running`. Reply to each custom tool call as soon as its `agent.custom_tool_use` event arrives.